# Timeline: What Must Be Settled When in a Claude Eval Hill-Climb

Hill-climbing improves a Claude-powered app by repeating a cycle: run a fixed eval, change something, run it again. Several safeguards work only at a particular moment, so this timeline orders them.

**Before any scores exist.** Write down the scrub predicate, the rule that decides which anomalous zeros are removed from a result. A typical anomalous zero is an attempt that completed with a score of 0 while using far less wall-clock time and far fewer requests than the task's normal floor. The rule is pre-registered, and later reports show the raw figure next to the scrubbed one.

**Before the first round.** Prove two things about the eval. The mechanism to be tuned must really be connected, and the headline number must come out the same when recomputed from the raw per-case results. A loop that skips these proofs may be tuning a disconnected mechanism or a mis-aggregated number, improving an artifact while shipping nothing.

**From the first round to the last.** Keep the runner and its dependencies pinned. A serving platform or harness can alter execution semantics mid-run, including environment reuse, batching and defaults, and rounds on either side of such a shift cannot be compared. If the loop depends on something like one environment per case, confirm it from the run artifacts instead of assuming it.

**At the close of every round.** Write state. Saving only when the loop finishes leaves nothing to resume from after an interruption. With state written each round, a new session reads `_state.json` and the per-round `vN/` directories and carries on from exactly where the previous one stopped.